The data handling status of fast mode has two entries on Claude Platform, and both read "eligible". Fast mode is the faster inference configuration that gives supported Claude models up to 2.5x higher output tokens per second. It is eligible for zero data retention (ZDR), although restrictions on that eligibility apply to Covered Models. It is also eligible for HIPAA readiness. The endpoint that these terms apply to is the Messages API endpoint `/v1/messages` when the request sets `speed: "fast"`.